"I can read the conversation, but where do I send the next line?" asks a developer wiring a hotel's concierge agent into a lobby tablet. She already fetches what the agent has said, and is now hunting for a separate address for guests' questions and for the output of her room-availability lookup.

She already has the address. In Claude Managed Agents (beta), a session's events path serves both directions, and the HTTP method picks the operation:

```
GET  /v1/sessions/{session_id}/events   # ListEvents
POST /v1/sessions/{session_id}/events   # SendEvents
```

`GET` returns the session's events page by page. `POST` delivers events to the session: the guest's question goes in as a user message, and the lookup's output as a tool result. Raw HTTP requests carry `anthropic-beta: managed-agents-2026-04-01`, an `anthropic-version` header and an API key. The Python and TypeScript SDK methods are `client.beta.sessions.events.list` and `client.beta.sessions.events.send`.